**Q: My regression check on List User Activity expects `message_count` and `action_count` to stay stable. Should the November 2026 session change have moved them in one direction only?**

No. On November 20, 2026, the Claude Enterprise Analytics API began a gradual switch to a rule where a session in Chat and Cowork unified starts at Claude's first successful Bash command, file creation, or file edit on a UTC day. List User Activity divided activity between the `chat` and `sessions` objects in `chat_cowork_unified_metrics`:

- Messages counted in `chat` before the session started and in `sessions` after it, so `message_count` could rise or fall in each object.
- Tool actions and file edits counted in `sessions` during the session, so `action_count` and `file_edit_count` could rise or fall.
- `sessions.distinct_session_count` could rise, or fall for some users.